**Charging for unchanged copies of GPLv3 source code**

Any price, or none, may be set for each unchanged copy of a GPL-licensed program's source code, and support or warranty protection may be sold for a fee. The medium does not matter, but conditions attach: a conspicuous, appropriate copyright notice on each copy, intact notices about the license and any section 7 non-permissive terms, intact no-warranty notices, and a copy of the license for every recipient. These terms make up section 4, Conveying Verbatim Copies, of the GNU General Public License v3.0, which Anthropic's anthropics/skills repository lists as the license for FFmpeg 7.0.2.